**Decision guide: which part of "Tokenomics on AWS" addresses which cost question**

Anthropic's description of the webinar "Tokenomics on AWS: Control and optimize your Claude spend" holds that the bill for running Claude on AWS is not set by the per-token price alone. Default models, admin controls and how agents are built also shape it, and Anthropic says the customer controls every one of them. The session, which Anthropic and AWS have scheduled for October 21, 2026, will present two before-and-after cost comparisons. The guide below matches a cost question to the comparison that covers it.

**If the question is how to set up admin or spend controls,** the first comparison applies. It covers admin setup and spend controls for Claude Code, Claude Enterprise and Claude Desktop on Amazon Bedrock.

**When the concern is which models are used by default,** the first comparison is again the relevant one. Default model settings for the same three products are part of it, including how to pick default models and settings that keep cost in check.

**For a builder who has an agent on the Claude API and wants to know what it costs,** the second comparison applies. Its measure is cost per completed task, taken for an existing agent.

**Where the aim is to lower the cost of an API application,** the second comparison shows a three-step method:

1. Measure cost per completed task for the existing agent.
2. Use Claude Code to find savings and apply them in the API application.
3. Measure again and compare the results.

A team that both administers Claude products on Amazon Bedrock and builds an agent on the Claude API has questions that fall under both comparisons.